`StartRawRecording()` in the Zoom Windows Meeting SDK enables raw data capture through SDK callbacks, and with raw recording it must be called before any video data can be captured. Despite its name, it does not create a recording file on disk. The call needs host/co-host permissions or special SDK app privileges. The Zoom plugin's guide warns that a result of `SDKERR_WRONG_USAGE` may mean permissions are lacking.

```cpp
SDKError err = recordingCtrl->StartRawRecording();
```